# Failure mode analysis: the CMEK webhook as a detector

The detector under analysis is the pair of organization webhook events (beta, Claude API) for customer-managed encryption keys (CMEK), known as external keys in the Admin API. `external_key.failed` reports that the organization's key management service (KMS) keeps refusing Anthropic's use of a key. `external_key.recovered` follows a failure event once Anthropic uses the key and it works.

| Failure mode | Mechanism | Signal that might be lost |
| --- | --- | --- |
| Key sits unused | Refusals are visible to Anthropic only during a request that uses the key | `external_key.failed` |
| Traffic stops after a refusal | After about a day with no request since the last refusal, Anthropic gives up waiting for a success | `external_key.recovered` |
| KMS is down or times out | An outage doesn't count as a refusal | Both events |
| Many organizations are hit together | The fault might lie with Anthropic or a cloud provider | Both events and the emails |
| Circular dependency | The default workspace's key fails, and it encrypts the endpoint's name, description, or signing secret | Every event until that key works again |

The last row has the widest effect. It can silence the `external_key.failed` event for the very key that failed, along with unrelated event types on the endpoint.

**Mitigations**

1. Alert on the Messages API errors `cmek_key_disabled`, `cmek_key_network_blocked`, and `cmek_key_unreachable`. These come back in request responses and don't pass through the endpoint.
2. Catch up on missed events at a regular interval.
3. Confirm a repair actively: validate the key again with `POST /v1/organizations/external_keys/{external_key_id}/validate`, and repeat the Messages API check in each workspace that uses it. Waiting for `external_key.recovered` isn't a confirmation method, since it might never arrive.